Sales reps want suggested replies while a prospect is still on the call, so a developer is pricing out quicker generation and comparing Claude models.

Fast mode delivers up to 2.5x higher output tokens per second, at these prices per million tokens:

| Model | Input | Output |
| --- | --- | --- |
| Claude Fable 5.2 | $16 | $80 |
| Claude Mythos 5.2 (limited availability) | $16 | $80 |
| Claude Opus 5.6 | $8 | $40 |
| Claude Opus 5.5 | $8 | $40 |
| Claude Opus 5 (research preview) | $10 | $50 |

Prompt caching multipliers and the data residency multiplier apply on top of these figures. Storing the product catalog with a 5-minute cache write (1.25x) on Claude Opus 5.6 in fast mode costs $10 per million tokens. US-only inference (1.1x) raises that model's fast mode rates to $8.80 and $44. Fast mode can't be combined with the Batch API.